A school's grading assistant mounts a score sheet into an agent session and asks for a class report. When the run finishes, the developer lists the session's files expecting only the report and finds the original score sheet among the entries.

That result is normal in Claude Managed Agents. A call to `client.beta.files.list` with `scope_id=session.id` returns the files you mounted as well as the agent's outputs. Python code that collects outputs should therefore check each entry's `downloadable` field and skip the ones where it is false:

```python
files = client.beta.files.list(
    scope_id=session.id,
    betas=["managed-agents-2026-04-01"],
)
for f in files.data:
    if not f.downloadable:
        continue
    file_content = client.beta.files.download(f.id)
```

The check comes before `client.beta.files.download`, so the loop only requests entries marked downloadable.